`tasks/get` is the JSON-RPC method that an MCP client uses to query a task under SEP-2663, the Model Context Protocol Tasks Extension proposal (created 2026-04-27, status Final). A task is the asynchronous handle that a server may return for a `tools/call` request instead of a final result. The request's `params` object holds one field, `taskId`, a string naming the task to query.

```typescript
interface GetTaskRequest extends JSONRPCRequest {
  method: "tasks/get";
  params: {
    /** Identifier of the task to query. */
    taskId: string;
  };
}
```

SEP-2663 is preserved as a historical record of the accepted design, and the current MCP specification holds the authoritative requirements.